**The Update your branch from the base setting**

**Update your branch from the base** sets when PR Steward merges the base branch into your pull request's branch. PR Steward is the Claude Code agent that works on GitHub pull requests you open. The setting takes one of three values: **When it falls behind**, **Only on conflicts**, or **Never**. You can set it while the **Failing CI and merge conflicts** toggle is on, with **Customize** selected under **PR Steward** in **Settings > Code** on claude.ai.